How should a car rental company's fleet report keep going after a pause without looping forever? Its developer has a `while True` loop and wants a ceiling.

With Agent Skills (instruction and script folders run by the code execution tool) in the Claude Messages API, a `pause_turn` stop reason marks a paused long-running operation. A bounded pattern in the Python SDK checks `response.stop_reason` after each call and caps continuations with `max_retries = 10`. Here `response` and `messages` come from the first request:

```python
max_retries = 10
for _ in range(max_retries):
    if response.stop_reason != "pause_turn":
        break
    messages.append({"role": "assistant", "content": response.content})
    response = client.messages.create(
        model="claude-opus-5-6",
        max_tokens=4096,
        container={
            "id": response.container.id,
            "skills": [{"type": "custom", "skill_id": "skill_01AbCdEfGhIjKlMnOpQrStUv", "version": "latest"}],
        },
        messages=messages,
        tools=[{"type": "code_execution_20250825", "name": "code_execution"}],
    )
```

Each pass resends the same `skills` and `tools` as the first request. The container ID matters, because a continuation without it runs in a new container and loses earlier files from the turn.